**We test a lot of MCP servers with enterprise-managed authorization in the MCP Inspector. How do I make sure our client credentials only ever go to the authorization server we intend?**

Pin it with **Resource AS Expected Issuer** (`oauth.expectedIssuer`). The setting limits the client credentials used at the resource authorization server, such as a client secret or private key, to the authorization server you name.

If the issuer doesn't match, the Inspector stops before the ID-JAG exchange, the step that trades your enterprise IdP sign-in for a grant redeemable at the resource authorization server. No ID-JAG is minted and no client credential is sent.

There is one interaction to know about: while `oauth.expectedIssuer` is set, the Inspector ignores **Skip issuer metadata validation** for that server, so checking that box has no effect there.